A travel-booking startup plans two features. One is a chat window that streams answers and calls the startup's own flight-search function. The other is an agent that keeps state while it works and runs its tools somewhere the team doesn't have to operate.

These map to two Anthropic surfaces. The chat window belongs on the Messages API, the primary surface for single requests, streaming chat, tool use, batch processing, prompt caching, structured outputs and custom agent loops. The second feature fits Claude Managed Agents, which is in beta. It is hosted by Anthropic and serves stateful agents managed on the server, with Anthropic-hosted tool execution, persistent agent configs and a sandbox per session.

The `claude-api` skill, an open-source Agent Skill bundled with Claude Code, carries reference material for both surfaces, so typing `/claude-api` with a description of either feature gets help on it.